A sender written as `Agent Alerts <cma-server@example.com>` isn't valid for a self-hosted Claude Managed Agents server, because the sender of its risk detection emails can't carry a display name. The plain form `cma-server@example.com` is the one to use. No default sender exists, so an operator who sets up email has to supply this address. It is one of the three required email settings, named `mail.from`, with the environment variable `CMA_MAIL__FROM`.